**Uploaded plugins in Claude Desktop on 3P**

An uploaded plugin in Claude Desktop on third-party (3P) loads in tasks, chats, scheduled tasks, and Code sessions. The exception is any place where the organization's plugin of the same name loads, since the uploaded one doesn't load there. A plugin that was uploaded with an earlier version of Claude Desktop may load in only one tab; in that case the user should upload it again.